Events are sent in arrival order by a dental office scheduling bot: first the receptionist's new note, then the outcome of a slow calendar optimization. On a message thread, some of these requests fail with an `unexpected tool_use_id` error.

The optimization is an async tool call, and its outcome is a late result, sent after the call's first result. On a continue request (any request after the create request that starts a thread), the Claude Messages API expects a late result in a specific spot. It goes in the request's first message, and within that message it comes before any text. Elsewhere in `messages`, it can cause a 404 error or the `unexpected tool_use_id` error.

The bot should build the first message with the late `tool_result` block at the front and the receptionist's note after it. Even a correctly placed late result can return `thread_not_found`, so the bot still handles that 404.